For a quick review of an investment committee memo, Markdown is an available format, while the default deliverable is a professionally formatted Word file (.docx). Financials and returns are to appear in tables, "not just prose". A user who supplies the firm's standard memo template should get a memo built on that template. Claude receives these output instructions from the ic-memo skill in the anthropics/financial-services repository on GitHub, published by Anthropic.